Linked billing, in beta from Anthropic, moves only the bill to a customer's Claude Console organization. The requests themselves run in the organization of the platform that built the app. As a result, settings in the customer's organization, such as IP allowlists, encryption keys, and data retention, don't apply, and content is handled under the platform organization's agreement with Anthropic. Rate limits, model access, and service tier also come from the platform's organization, and all linked customers share them.